Two subcommands of the `claude-api` Agent Skill deal with migration on the Messages API:

```text
/claude-api migrate
/claude-api preserved-thinking-migration
```

The first gives step-by-step guidance for moving to a newer Claude model, with the breaking changes and behavior shifts included. The second works on `thinking` blocks: it finds the history edits that invalidate them, measures those edits, and fixes them.